Code-based grading scores a model's outputs with standard code, mostly string matching and regular expressions. The Claude Cookbook recipe "Building evals" (March 3, 2024) mentions two common versions: checking for an exact match against an answer, and checking that a string contains one or more key phrases. Its Python example of the exact-match version compares Claude's output with the golden answer, which is the reference for that question:

```python
def grade_completion(output, golden_answer):
    return output == golden_answer
```